**Q: Once a PO is approved, where does it end up? We may connect our accounting system later but haven't yet.**

That depends on the connection. Under the inventory-planner skill in Anthropic's Small Business plugin, approved purchase orders (POs) go into the ledger when QuickBooks or NetSuite is connected. The `ap-processor` skill can then run the three-way match when the bill arrives, comparing what was ordered, what showed up and what was billed. When neither system is connected, as in your case, Claude is told to keep the POs as files and to tell the owner that those files are the matching record. The skill's reason: "A PO nobody can find later is a PO that cannot catch an overbilling."